A managed settings file or MDM policy that Claude Code outranks with another source still controls several things. It can point the sandbox at its binaries through `sandbox.bwrapPath`, `sandbox.socatPath` and, for `ripgrep`, `sandbox.ripgrep`. It can also set `sandbox.network.strictAllowlist`, `sandbox.filesystem.disabled`, `forceRemoteSettingsRefresh` and `allowAllClaudeAiMcps`, because all admin sources are consulted for these. Opting out of the commit trailer works from any tier as well, using `attribution` or its deprecated counterpart `includeCoAuthoredBy`.